Halfway through setup, Jonas stopped. He runs systems for a subscription coffee roaster and had carefully made a limited, read-only key in Stripe. Now the form in front of him asked for a "secret key," and he wondered whether he had made the wrong kind and needed to fetch the account's main one.

He had the right key. In the connect form for the Stripe connector in Claude Tag, the field labeled **Claude's secret key** accepts a Stripe restricted key. The label is only the name of the field. It is not a constraint on the key type.

A restricted key with read-only resource permissions is in fact the recommended credential for this connector, and the account's full secret key is the one to avoid. Jonas can paste his restricted key into the field, keep the preset `api.stripe.com` under **Allowed websites**, and click **Connect**.